**Appended text for a `wait` answer after a user message**

The answer to a held `wait` call gets an addition in one case. With async tools on the Claude Messages API, a user message ends the hold (the time the call stays unanswered), and the application answers the call. If an async call stays running, Anthropic recommends ending the answer's `content` with a space followed by this text:

```text
If a message from the user follows that you have not answered and it needs a tool call, make that call now. Otherwise write your reply in a response with no call, even if you can only say that the work is still running. Do not call wait in that response.
```